# Design note: supporting URL mode elicitation in an MCP client

**Scope.** This note describes what a Model Context Protocol (MCP) client does when a server requests URL mode elicitation, following the 2026-07-28 specification. Elicitation is a server's request for user input. URL mode moves that interaction to an external page, so its data, apart from the URL, is not exposed to the client.

**Stability.** URL mode was introduced in specification version `2025-11-25`. Its design and implementation may change in later protocol revisions.

**Sequence the client takes part in.**

1. The client sends `tools/call` (id 1).
2. The server needs more information, creates a `requestState` that encodes the URL info, and returns an `InputRequiredResult` holding a URL mode `elicitation/create` along with that `requestState`.
3. The client asks the user for consent to open the URL.
4. After consent, the client opens the URL in the browser.
5. The client sends `tools/call` again (id 2) with the accept response and the `requestState`.
6. The server reads the URL info from `requestState`. It may block until the request is fulfilled, or reply with another `InputRequiredResult`.
7. Once the browser interaction completes, the server continues processing and returns the result for id 2.

**Responsibilities.** The client's part is narrow: it provides the user with context about the URL the server wants them to visit, and it must clearly show the target domain or host before navigating. Its bearer token is unchanged by the elicitation.

**Controls.** Step 6 can leave the user waiting or bring another prompt. The interface SHOULD include manual controls for retrying or cancelling the original request, or some other way to resume interacting with the client.